**Running Claude Opus 4.6 with a million tokens of context in Claude Code**

To work with 1M tokens on Claude Opus 4.6 in Claude Code, a paid-plan user has to choose that larger context window explicitly. Pro subscribers first need usage credits enabled, since access on that plan depends on them. The choice itself is made through the `/model` command, where the entry to select carries a `[1m]` suffix:

```
claude-opus-4-6[1m]
```